Authorship of Claude's instructions stays entirely with the builder when a product is meant to be non-promptable, that is, to have limits the product enforces. An opt-in field where end customers type their own directions conflicts with this just as a mandatory one would, because custom instructions are excluded even when optional. The guardrail, one of those that limit instructions, is called "write every instruction yourself."